Priya administers Claude for a logistics company on a Claude Enterprise plan. Token consumption jumped in March, and her director wants names: which employees are using the most? She has been asking team leads to guess.

The Claude API's Get Per-User Token Usage endpoint answers this directly. It returns token usage per user across a date range, ranked by a token metric she chooses, so the heaviest consumers come first by default.

```http
GET /v1/organizations/analytics/user_usage_report?starting_at=2026-03-01T00:00:00Z&ending_at=2026-04-01T00:00:00Z
```

Her organization qualifies because the endpoint is available on a Claude Enterprise plan, and she needs an API key with the `read:analytics` scope. Only usage attributed to a user account appears. The endpoint is a legacy report, and new integrations should use `GET /v1/organizations/analytics/usage` in the Usage and Cost Analytics API instead.